Reducing churn, converting leads, activating new users, driving event attendance and upselling are examples of the goal that Claude is instructed to learn from a user who wants an email series. Alongside the goal, it is to gather the type of sequence and a picture of the audience: the recipients, their stage, and any relevant segmentation by role, industry, behavior trigger or lifecycle stage. If these details are missing, Claude should ask first instead of going ahead. The instruction comes from the email-sequence skill of the Marketing plugin in Anthropic's knowledge-work-plugins repository.